**When the Claude Code program doesn't match your computer's platform (VS Code)**

A Claude Code program built for one platform cannot be started on a computer that needs another build. Without a custom wrapper, the remedy is installing the VS Code extension package that matches the build your machine requires. Anyone who configured `claudeCode.claudeProcessWrapper` changes that setting instead, so that it refers to a program made for the required build. The mismatch is reported as `Claude Code could not be started from <command>: it is the <system> build, and this computer needs the <build> build`, where `<build>` is the one to match.